**A branch guarded by an enum comparison never runs anymore (PHP)**

*Since moving to v1 of the Claude API PHP SDK, the `if` below is skipped every time. There's no error and no log line. What am I missing?*

```php
$tool = CodeExecutionTool20250825::with(allowedCallers: [AllowedCaller::DIRECT]);
if (in_array(AllowedCaller::DIRECT, $tool->allowedCallers, true)) { /* ... */ }
```

The array no longer holds the enum case. In v1, the release for API version `2026-10-21`, the SDK stores the value of the case you passed, so searching for `AllowedCaller::DIRECT` itself returns false. The failure is silent because nothing throws. Earlier versions kept the case as passed, which is why the same line used to match. Search for the value:

```php
if (in_array(AllowedCaller::DIRECT->value, $tool->allowedCallers, true)) { /* ... */ }
```

The `with()` call can stay as it is.